# Troubleshooting questions for Anthropic C# SDK contributors

These answers follow the CLAUDE.md file in anthropics/anthropic-sdk-csharp.

**A real API response fails to deserialize or validate. Where is the bug?** A missing "required" field, an unknown enum member or a nullability mismatch points at the OpenAPI spec from which the types are generated. Broken retries, SSE parsing, serialization or disposal in generated infrastructure point at the generator, where one fix reaches every SDK. Either is worth flagging as upstream, even if a local patch lands first.

**Why does lint fail over a mere suggestion?** Besides `dotnet csharpier check .` (a pinned version, restored by `dotnet tool restore`), lint runs `dotnet format style` and `dotnet format analyzers` at info severity, so IDE/CA suggestions count. Fixing is preferred to suppressing, a genuinely needed suppression gets a comment, and CI, not a local run, is the source of truth.

**Why does `./scripts/lint` fail on a new example?** It fails when a project under `examples/` is missing from `examples/Anthropic.Examples.sln`, the solution through which `./scripts/build` compiles examples. Examples target `net8.0` and should take credentials from the environment.

**Which tests need the mock API server?** Only the generated `Services` tests and their `*MultiClientTest` wrappers do. `./scripts/test` starts the Node-based server (`./scripts/mock`, port 4010) first, or `TEST_API_BASE_URL` can point elsewhere. Live cloud-provider tests require `ANTHROPIC_LIVE=1`.

**Can a member missing on netstandard2.0 simply be guarded out?** A guard around `HttpStatusCode.TooManyRequests` once silently switched off 429 retries for all netstandard2.0 consumers. Writing `(HttpStatusCode)429` would have preserved them.

**Why are polyfilled attribute and compiler types `internal`?** Public copies of these stand-in types collide with consumers' own polyfills. Types available as netstandard2.0 packages, `System.Collections.Immutable` and `System.Threading.Tasks.Extensions`, are referenced instead of polyfilled.